**Adding a second beta to existing Claude SDK code**

An SDK call that already enables one experimental Claude API feature gains another by listing a second name. Java is the language that chains calls: `.addBeta("feature1").addBeta("feature2")`. Go uses a typed slice: `Betas: []anthropic.AnthropicBeta{"feature1", "feature2"}`. Rust passes both to one method: `.betas(["feature1", "feature2"])`. C# assigns `Betas = ["feature1", "feature2"]`, and PHP writes `betas: ['feature1', 'feature2']`. TypeScript and Ruby share `betas: ["feature1", "feature2"]`. In Python, the second name becomes another element of the `betas` list: `betas=["feature1", "feature2"]`.